A consultant juggles a months-long database migration with several smaller tasks. When he returns to one after two weeks away, he has to retell Claude Code what was decided, what was merged and what remains.

One engineer on the Claude Code team uses an advanced memory pattern that fits: a notes directory. The engineer tells Claude to maintain a notes directory for every task and project, updated after every PR, and then points `CLAUDE.md` at it. `CLAUDE.md` is the hand-maintained file of instructions for Claude.

The consultant could add lines like these to his `CLAUDE.md`, with a folder name of his choosing:

```
Task and project notes live in notes/.
Keep notes for every task and project, and update them after every PR.
```

This is one engineer's working habit, set up through instructions to Claude.